Dana, a budget analyst at a federal agency, heard from a colleague that Claude could look through her work mail and follow the team's saved routines. She searched the home screen of Claude Desktop for a place to set that up and found nothing obvious.

In Claude Desktop connected to Claude for Government, the place to look is **Plugins** in the sidebar. It holds three kinds of add-on: connectors, which let Claude reach another service; plugins, which package skills and commands; and skills, which each teach Claude one task. If Dana's sidebar shows **Customize** instead, she has an earlier version of the app, where the same item goes by that name.

Should she open it and find that a connector, plugin, or skill she expected is missing, the person to ask is her organization's owner.